One agent run can end abruptly or finish normally depending on the size of the model's context window. If the window caps at 200,000 tokens, the run stops hard once its input reaches that amount; if the window holds 1M tokens, as on Claude Opus 4.6 and Claude Sonnet 4.6, it continues. The lower figure is the cap of earlier models, which the Claude Cookbook's March 20, 2026 context engineering notebook plots as a dashed "200K" reference line.